**Isn't it a rule now that Tier 1 MCP SDKs must support twelve months of past revisions?**

SEP-2596 did not make that a rule. The Model Context Protocol's feature lifecycle and deprecation policy, created 2026-04-17, offered it as a way to close a known gap: if an SDK supports only the newest revision, users can upgrade past a feature's Deprecated marker without seeing it. The suggested fix was to require Tier 1 SDKs to support every revision released as Current within a trailing window at least as long as the twelve-month deprecation floor. SEP-2596 raised this among its open questions and said the policy belongs in an amendment to SEP-1730, the SDK tiering system, to be pursued alongside it.